The inner loop of the 4D Framework for AI Fluency pairs two of the framework's four competencies, Description and Discernment. It guides daily AI interactions. Description means communicating clearly what you need and how AI should approach it, and Discernment means evaluating what AI gives back before acting on it. Claude Academy's AI Fluency for Builders course contrasts it with the outer loop, which holds Delegation and Diligence.